**Q: Zoom Cobrowse SDK methods. Which ones are there?**

The zoom-cobrowse-sdk skill, a reference skill in the Zoom plugin found in anthropics/knowledge-work-plugins on GitHub, names six methods under its API reference for the Zoom Cobrowse SDK:

- `ZoomCobrowseSDK.init()`
- `session.start()`
- `session.join()`
- `session.end()`
- `session.on()`
- `session.getSessionInfo()`

Only `init()` is written on `ZoomCobrowseSDK` itself, and the other five are written on `session`. The skill points to `references/api-reference.md` for all SDK methods and interfaces, and it also links Zoom's own API reference at https://marketplacefront.zoom.us/sdk/cobrowse/.